A detach request that leaves Anthropic Human Review off can be refused, so a Python script taking a workspace off its customer-owned bucket sends two settings together. It puts `safeguards_storage` on `internal` and `human_review` on `enabled`, and passes the Enterprise Frontier Safeguards (EFS) beta value `efs-2026-10-01`.

```python
client = anthropic.Anthropic()

workspace = client.beta.organization.workspaces.update(
    "wrkspc_01AbCdEfGhJkLmNpQrStUvWx",
    inference_data_privacy={
        "safeguards_storage": {"type": "internal"},
        "human_review": {"type": "enabled"},
    },
    betas=["efs-2026-10-01"],
)
```

The outcome can be read at `workspace.inference_data_privacy.safeguards_storage.type`, after checking that both objects are present. In the Anthropic Python SDK, this Admin API method is `client.beta.organization.workspaces.update`.